# Code Review: Domain Filters on Claude API Web Tools

A pull request adds domain filters to web search and web fetch, two server tools that the Claude API runs itself. The submitted Python tool list:

```python
tools = [
    {
        "type": "web_search_20250305",
        "name": "web_search",
        "allowed_domains": ["https://example.com", "*.python.org"],
        "blocked_domains": ["example.org"],
    },
    {
        "type": "web_fetch_20250910",
        "name": "web_fetch",
        "allowed_domains": ["example.com/blog"],
    },
]
```

**Both list types are present.** `allowed_domains` and `blocked_domains` are correctly placed as fields on the tool object, but one request can use only one of the two. Since the goal is a short approved list, drop `blocked_domains`.

**The scheme does not belong.** Entries are written without HTTP or HTTPS, so the first one should read `example.com`.

**The wildcard is in the host name.** An asterisk may appear only in the path, as in `example.com/*` or `example.com/*/articles`. Malformed domains such as `*.python.org` get a 400 `invalid_request_error` at request time. The wildcard is also unnecessary, because `python.org` already covers its subdomains. Writing `docs.python.org` would narrow results to that one subdomain.

**The fetch entry can never match.** Web search understands subpaths, so `example.com/blog` would match `example.com/blog/post-1` there. Web fetch compares the domain alone, and an entry containing a path matches no fetch URL.

**Check the characters.** A name typed with a Cyrillic letter can look the same as a Latin one while being another domain, and such homograph attacks can bypass a filter. Keep every entry ASCII-only.

The corrected list:

```python
tools = [
    {
        "type": "web_search_20250305",
        "name": "web_search",
        "allowed_domains": ["example.com", "python.org"],
    },
    {
        "type": "web_fetch_20250910",
        "name": "web_fetch",
        "allowed_domains": ["example.com"],
    },
]
```